**Q: Is Runway Agent meant for people who already know how to work video models?**

It was built for a wider group than that. Runway launched Runway Agent in June to make high-quality media available to anyone, because the best results from video models had been going to teams who knew how to use them. Someone with an idea for a commercial, a display ad or a music video can use it to reach professional-quality work, according to Anthropic's case study. The work is split two ways: Claude reads the brief and plans the piece, while Runway's skills, which capture its artists' best practices for each type of output, direct the decisions Claude makes along the way.